**Q: I update Claude Code plugins from a CI job where nobody can answer prompts. What happens when a plugin's install command has changed?**

For a command-source plugin, one whose marketplace declares an install command, a changed command needs your acceptance. The `-y, --yes` flag on `claude plugin update` accepts the changed install command without the prompt:

```bash
claude plugin update formatter@my-marketplace --yes
```

The flag is required when stdin or stdout isn't a TTY (an interactive terminal), unless you pass `--accept-command` instead. That alternative, available in Claude Code v2.1.271 or later, takes the `sha256` of a specific command reported by an earlier `--json` run. The two flags can't be combined, so choose one.